Someone who wants to highlight passages in a PDF, fill in its forms, redact parts of it or review it while working in Claude can find a plugin for those jobs in the Claude marketplace. The same plugin also handles viewing and annotating PDFs, and all of this is done directly from Claude. It is called Nutrient PDF Editor.